# Checklist: reading the Activity Feed from a standalone Claude Console organization

Standalone Claude Console organizations on the Claude API use a Console Admin API key for the Compliance API, since Compliance Access Keys exist only for organizations in a Claude Enterprise tenant. An organization admin works through these items in order.

- [ ] **Enable first.** The Compliance API has to be on for the organization before an Admin API key can call the Activity Feed.
- [ ] **Create the key afterward.** Only a key created while the Compliance API is on receives `read:compliance_activities`. Existing keys are not upgraded, because Compliance API scopes are assigned once, at creation.
- [ ] **Check Safety Cases timing.** To reach Safety Cases and Safety Notices, create the key while the Safety Cases API is available to the organization.
- [ ] **Store it as you would a production database credential.** This key also manages the Claude Console organization through the Admin API. Put it in a secrets manager, and keep it out of source control and SIEM forwarder configuration.
- [ ] **Export it under its own name.**

```bash
export ANTHROPIC_ADMIN_KEY=sk-ant-admin01-...
```

- [ ] **Adapt the cURL examples.** They read `$ANTHROPIC_COMPLIANCE_ACCESS_KEY`; write `$ANTHROPIC_ADMIN_KEY` in its place for Activity Feed calls. The separate name also means that anyone who provisions both key types does not overwrite a Compliance Access Key with the Admin API key.
- [ ] **Expect a boundary.** Beyond the Activity Feed, Safety Cases and Safety Notices, Compliance API endpoints need scopes that this key lacks, and they return 403 Forbidden.